`MCPServerName` is the field of `anthropic.BetaManagedAgentsMCPToolsetParams` that points an MCP toolset at a server. An MCP toolset is the entry in a Claude Managed Agents agent's `Tools` slice that gives the agent that server's tools. The field's value refers to the `Name` of a server declared in the agent's `MCPServers`. With the Go SDK's beta types, a server declared as `Name: "github"` is referenced like this inside `anthropic.BetaAgentNewParams`:

```go
Tools: []anthropic.BetaAgentNewParamsToolUnion{
    {
        OfMCPToolset: &anthropic.BetaManagedAgentsMCPToolsetParams{
            MCPServerName: "github",
        },
    },
},
```